Omar, a designer who works in the Claude Code Desktop app, wants his messages and Claude's replies set in a different typeface with restyled bubbles. He has started sketching code that redraws every message by hand.

That code would live in a mod, a Claude Code plugin, as a `ui.render` hook. Claude Code fires `ui.render` each time it's about to draw a render site, a place where a mod can draw, and the sites for transcript messages are `UserMessage` and `AssistantMessage`.

His goal doesn't require the hook. To change the bubbles and font of messages in the Desktop app, a mod author can style the messages with a theme instead. Omar drops the redrawing code and uses a theme for those two changes. This route applies to the Desktop app, where he works.